**How the Go SDK tool runner drives a Claude conversation**

Tool use on the Claude API is a loop: the model requests a tool, the application executes it, and the result goes back in the next request. The Go SDK's `BetaToolRunner`, a beta feature, automates that loop. Tools for it are built with the `toolrunner` package.

Defining a tool starts with an ordinary Go struct. The SDK reads the struct's `jsonschema` tags and generates the tool's input schema from them, so there is no separate schema to write:

```go
type GetWeatherInput struct {
    City string `json:"city" jsonschema:"required,description=The city name"`
}
```

Once a runner exists, there are three ways to advance it, and they differ in how much of the conversation your code sees:

- `RunToCompletion()` suits simple one-shot usage. You call it once and receive the final response.
- `All()` is an iterator that lets you process each message in the conversation.
- `NextMessage()` moves forward step by step.

A streaming variant is also available. It has its own constructor, `NewToolRunnerStreaming()`, and its own iterator, `AllStreaming()`.

The runner covers two stop conditions without help from your code. A `pause_turn` occurs when a server-side tool reaches its iteration limit, and the runner resumes that turn by itself. When `max_tokens` cuts off a tool call, the runner does not run that call.